A longer Claude prompt can be cheaper overall than a shorter one. Suppose a prompt sent many times to Claude Opus 5.6 sits a little under that model's 512-token caching threshold: every request then pays for uncached input. Expanding it makes it eligible for prompt caching, where reads cost far less than uncached tokens. The tactic suits prompts that are reused frequently and only slightly below the model's minimum cacheable prompt length.